A cricket statistics site on Claude Fable 5.1 turns match commentary into records of a fixed shape every 25 minutes or so, always with the same long scoring guide in front. The developer tried the usual trick of replaying the last request with no output to keep the guide stored, and it was rejected.

That trick is a prompt cache keep-alive, sent with `max_tokens: 0`. For 5-60 minute gaps on Claude Fable 5.2, Claude Fable 5.1 and their Mythos counterparts it is usually cheaper than the 1-hour cache lifetime (TTL), but some requests can't be reshaped into one. This applies to requests that use structured outputs (`output_config.format`), as this site does, and to requests inside Message Batches.

In both cases, set the 1-hour TTL and pay its 2× write price:

```json
"cache_control": {"type": "ephemeral", "ttl": "1h"}
```